A refresh token in Claude Platform Linked billing (beta) is single-use, with one exception: it can be repeated once within 30 seconds to recover a response that you lost. Sent again more than 30 seconds after its first use, it ends the customer's connection, the record tying their Claude organization to your user profile, and you must link them again. A failed refresh needs care as well. Some retries end the connection, and some failures mean pausing refreshes for every customer.